**Code review flagged my `while` loop as unbounded. Is the reviewer being fussy?**

*The loop calls the Claude API with `claude-opus-5-6`, runs my tools, and repeats while `stop_reason` is `tool_use`. Failures go back marked as errors, so I figured Claude would just give up.*

Your reviewer has a point. Marking a `tool_result` block with `is_error: true` tells Claude that the tool failed, but it doesn't guarantee that Claude stops trying. `claude-opus-5-6` might answer with a new `tool_use` block that calls the same tool again. That response has a `stop_reason` of `tool_use`, so your loop runs the tool once more, and a tool that keeps failing can keep the cycle going. Limit how many retries your loop allows: count the failed attempts, and leave the loop when the count reaches the cap you chose.